Shoppers using a flat-pack furniture helper ask things like which screw goes where, and the backend ships the same assembly manual to Claude with every single question. The developer would like to transfer it once.

Claude's Files API does this. One upload returns an ID, and each Messages API request carries that ID as `file_id` in a content block. In Python (`anthropic` SDK 0.124.0 or later, no beta header):

```python
import anthropic
from pathlib import Path

client = anthropic.Anthropic()
manual = client.files.upload(file=Path("wardrobe.pdf"))

for q in ["Which step attaches the doors?", "How many dowels are included?"]:
    response = client.messages.create(
        model="claude-opus-5-6",
        max_tokens=16000,
        messages=[{"role": "user", "content": [
            {"type": "text", "text": q},
            {"type": "document",
             "source": {"type": "file", "file_id": manual.id}},
        ]}],
    )
```

The saving is in repeated uploads. The manual's content is still billed as input tokens when it is used in messages. Amazon Bedrock and Google Vertex AI do not offer the Files API.